Ingrid has loaded thousands of embedded paper chunks into Pinecone for her startup's Claude-based research helper. What she lacks is the step from a typed question to readable passages the agent can use.

The `arxiv_search` tool in the Claude Cookbook tutorial "Claude RAG agents with LangChain v1" (March 14, 2024; Python, `langchain==0.1.11`, `pinecone-client==3.1.0`) does it in three steps. It embeds the question into a vector, asks Pinecone for the top five matches with their metadata, and joins their text into one string:

```python
query = "can you tell me about llama 2?"

xq = embed.embed_query(query)
out = index.query(vector=xq, top_k=5, include_metadata=True)
results_str = "\n\n".join([x["metadata"]["text"] for x in out["matches"]])
```

Here `embed` is LangChain's `VoyageEmbeddings` with Voyage AI's `voyage-2` model, and `index` is the connected Pinecone index. The passages come from a `text` metadata field, so Ingrid's chunks need it stored at upload. The tool returns `results_str`, with blank lines between passages.